**What the Breezy MCP server connects**

The Breezy MCP server is the component behind the Breezy HR MCP plugin on the Claude marketplace. It connects Claude directly to a user's own Breezy Hire instance. Through that link, the user can work with two kinds of data, position data and candidate data, and can both view that data and interact with it.